**Running a Claude Code subagent in a separate git worktree**

You can give a Claude Code subagent a git worktree of its own. One consequence to expect: any Bash or PowerShell command it issues returns an error if the command's working directory resolves to the main checkout. An error of that kind is the isolation check doing its job. The frontmatter line that turns this on in the subagent's definition is:

```yaml
isolation: worktree
```